**Our Claude API agent is optimized and in production. What should we keep running so the costs don't drift, and when do we revisit the setup?**

Keep two things in your loop: the eval, which measures pass rate on your test cases, and dollars-per-task logging. The Claude Cookbook guide "Cost Optimization on the Claude API" advises both, along with rerunning the sweep whenever something moves. A sweep is a comparison of configurations, such as model and effort level, on cost and pass rate together. Triggers for a rerun include a changed workload, newly shipped models, and an eval set that has grown with production edge cases. Log cost per task rather than relying on per-token price, since a cheaper model that takes more turns or retries can cost more end to end.